A backend developer opens the `screenshots/` folder after a run of Anthropic's Long-Horizon Coding Agent Demo and is puzzled to find text files among the images. She asks how an API with no screen gets checked.

ONBOARDING.md in the archived repository anthropics/riv2025-long-horizon-coding-agent-demo describes two verification mechanisms for the tests that the agent writes for the generated app, and both write to that folder.

Frontend tests run via `playwright-test.cjs`, which captures screenshots and console logs to `screenshots/`. Backend tests run via `backend-verify.cjs`, which shells out to `curl` and `aws` CLI commands and writes a `-result.txt` file and a `-console.txt` file to `screenshots/`.

The files ending in `-result.txt` are therefore backend evidence. For a backend test to be marked passing, that file must contain these two strings:

```
VERIFIED_BY: backend-verify.cjs
RESULT: PASS
```